A crossword-clue tool for regional newspapers is getting an internal support console. Its author created a new service account for the console, in the same Claude organization, so staff could look up or end a newspaper's billing tie. Every attempt returns `403`.

Linked billing, in beta as part of Claude Platform OAuth, accepts only one caller for the status check (`GET /v1/user_profiles/{id}`) and the unlink endpoint (`POST /v1/user_profiles/{id}/unlink`). That caller is the operator service account of the app whose client ID appears in `oauth_app_id`. Anyone else is refused with `403`, so the console's back end has to make these calls as that operator account.

One more case gives the same status: the correct operator service account presenting a token that's limited to one session. If `403` persists after the switch, use a token of that account without the single-session limit.